**Q: I've read about lots of prompting techniques. How do they fit together in one real prompt?**

Anthropic's article "Best practices for prompt engineering for 2026" (November 10, 2025) says the art is selecting the right combination for your need, not using every technique. Its sample prompt extracts key financial metrics from a quarterly report as JSON and combines five techniques:

- Explicit instructions state exactly what to extract.
- Context explains that the data is for automated processing, so only valid JSON will do.
- An example structure shows the format.
- Permission to express uncertainty says to "use null rather than guessing."
- Format control says to begin with an opening brace.

The example structure is:

```
{
  "revenue": "value with units",
  "profit_margin": "percentage",
  "growth_rate": "percentage"
}
```